# Worked example: two organizations and a heavy week of usage

Two companies each use Claude and Claude Code through one subscription. A Team or Enterprise plan covers Claude on the web, desktop and mobile apps, together with Claude Code in the terminal.

At both companies, work is divided in the same way. Analysts and writers use Claude for research, analysis, drafting and cross-team collaboration. Developers use Claude Code for development tasks and coding workflows in the terminal. A product launch approaches and usage climbs at both.

**Company A is on a Team plan.** Its members have included usage limits, and a developer reaches hers midweek. Company A can enable extra usage, a setting that lets team members continue working after they reach the included limits. Extra usage applies to Claude as well as Claude Code, so it would also help an analyst who ran out while working in the desktop app. An organization on a seat-based Enterprise plan has the same option.

**Company B is on a self-serve Enterprise plan.** Self-serve Enterprise counts as a usage-based Enterprise plan, and such plans have no per-seat usage limits. A developer at Company B has no per-seat ceiling to reach during the launch week. Usage is based on consumption and billed at API rates, so the effect of the heavy week appears in billing.

The plan's billing model explains the difference. Team and seat-based Enterprise plans have included limits and optional extra usage, and usage-based Enterprise plans bill for what is consumed.